**Computer use tool versions for Claude Haiku 5.5**

The computer use tool comes in dated versions, and for Claude Haiku 5.5, launched October 7, 2026, the right one depended on the platform:

| Platform | Version to use |
|---|---|
| Claude API | `computer_toolset_20260801` |
| Google Cloud | `computer_toolset_20260801` |
| Amazon Bedrock | `computer_20251124` |

The older `computer_20250124` is not an option with this model: a request to Claude Haiku 5.5 that uses it returns a 400 error.